**Do and don't: controlling how Claude Sonnet 5.5 responds**

These rules cover the settings that shape a response from the legacy model `claude-sonnet-5-5`.

**Do choose an effort level for each workload.** Effort is the control for thinking depth, latency, and cost. Claude Sonnet 5.5 uses adaptive thinking by default, which means the model decides how much to think, and effort steers that choice.

**Don't assume both Sonnet models start from the same level.** On the Claude API, the default is `high` for Claude Sonnet 5.5 and `medium` for Claude Sonnet 5.6.

**Do check for a default before sending effort to another model.** A Claude model without a default effort value does not support the parameter. Claude Fable 5.2, Claude Opus 5.6, Claude Sonnet 5.6, Claude Haiku 5.5, and Claude Sonnet 5.5 all have one.

**Don't send the `"disabled"` thinking type.** Claude Sonnet 5.5 answers it with a 400 error.

**Do use the lowest thinking setting when up-front thinking is unwanted:**

```
thinking: {type: "between_tools"}
```

**Don't pair that setting with an effort level above `high`.** It has to be sent at `high` effort or below. The default for Claude Sonnet 5.5 on the Claude API already satisfies this condition.

**Don't set `temperature`, `top_p`, or `top_k`.** One of them is enough to make Claude Sonnet 5.5 return a 400 error. A shared helper that fills in these fields for every model needs to omit them entirely for this one.